Aiko, a data engineer, is tired of reminding Claude Code not to drop tables on her test database. She wants a hard stop that also tells Claude why.

A `PreToolUse` command hook fits: it is a shell script that Claude Code runs before a tool call, passing the call as JSON on stdin. When the script signals only through its exit code, exit 0 reports no decision. Exit 2 denies the tool call, so Claude Code blocks the command and shows Claude whatever the hook wrote to stderr.

```bash
#!/bin/bash
INPUT=$(cat)
COMMAND=$(echo "$INPUT" | jq -er '.tool_input.command // ""') || { echo "Blocked: can't read hook input" >&2; exit 2; }

if echo "$COMMAND" | grep -qi "drop table"; then
  echo "Blocked: dropping tables is not allowed" >&2
  exit 2
fi
exit 0
```

Aiko registers the script under `PreToolUse` with `"matcher": "Bash"` and `"type": "command"`.